**Q: We deploy Claude on both Google Cloud and Microsoft Foundry. Do I need different beta header names per cloud for the thinking-signature check, and is it even active there?**

It is active. The preserved-thinking check, which requires the history before a replayed `thinking` block to match what its `signature` recorded on models such as Claude Fable 5.1, runs on Amazon Bedrock, Claude Platform on AWS, Google Cloud and Microsoft Foundry. Where a platform offers the related betas, the header names are the same, so you don't need a per-cloud mapping. Availability is the part to verify. Each beta's own page lists its platforms, and for a platform not listed there you should read that platform's own documentation before assuming the controls are offered.